A seed-swap cooperative runs an agent on the Claude Messages API that sifts long nursery catalogs. The developer capped page retrievals with `max_uses`, yet the logs show a code run ending in an error and a multi-request turn with more retrievals than the cap.

Both follow from dynamic filtering, the web fetch feature (`web_fetch_20260209` or later, on Claude 4.6 and later models and Claude Mythos Preview) in which Claude writes and runs code to trim fetched pages. That code runs on the code execution tool, so its fetches follow separate rules. Exceeding the limit from code ends the code execution run with an error, whereas exceeding it through direct calls returns `max_uses_exceeded`. When a turn continues across requests, after `pause_turn` or a message containing only `tool_result` blocks, fetches made from code in the earlier requests are not counted against the limit.